# Support thread: "Skill files appeared in my project folder"

**Developer:** I launched `ant beta:worker poll` on my Mac from inside a repository to serve a self-hosted Claude Managed Agents environment. Now the repository contains downloaded skills and files that the agent's tools wrote.

**Support:** That is the default behavior. `--workdir` decides where the worker downloads skills and where tools read and write files, and its default is `.`, the directory that you started from.

**Developer:** I tried `mkdir /workspace` to fix that, and it failed.

**Support:** The macOS root volume is read-only, so `mkdir` can't create that path. Choose a directory that you can write to, and create it first, because it must exist before the worker starts:

```bash
mkdir -p "$HOME/workspace"
ant beta:worker poll --workdir "$HOME/workspace"
```

**Developer:** Done. I have been typing `--environment-id` and `--environment-key` on every launch. Can I avoid that?

**Support:** Yes, each flag also reads from an environment variable. `ANTHROPIC_ENVIRONMENT_ID` names the environment whose queue the worker serves, and `ANTHROPIC_ENVIRONMENT_KEY` authenticates the worker to that queue. Export them on the worker host. If you add an `--on-work` script later, which the poller calls for each claimed work item, the poller passes both variables to it.

```bash
export ANTHROPIC_ENVIRONMENT_ID=...
export ANTHROPIC_ENVIRONMENT_KEY=...
```

**Developer:** Next week I plan to attach a memory store. Is this setup enough?

**Support:** Not yet. Memory stores add requirements on top of the base host requirements, and on macOS you must prepare the host before using them. Managed Agents is also in beta, on the Claude API and on Claude Platform on AWS.